The send-one-then-fan-out pattern lets parallel Claude API requests share a prompt cache entry. An entry becomes readable only after the first response begins streaming, so N requests with an identical prefix launched together all pay full price, as none can read what the others are still writing. The pattern has three steps: send a single request, wait for its first streamed token, then release the remaining N-1. Waiting for the complete response is unnecessary, and the later requests read the entry that the first one wrote.